**Q: Last I checked, Claude Tag configurations weren't supported on self-hosted environments. Is that still true?**

That changed in Claude Code 2.1.353 (December 18, 2026). The release added self-hosted runner support for Claude Tag configurations on self-hosted environments, and the support comes through this command:

```bash
claude self-hosted-agent-proxy
```

Two conditions came with it. The feature was released as a public beta, and it was released for Linux. Before you plan around it, confirm that you're running Linux and that `claude --version` reports 2.1.353 or later, and take the beta status into account.